The `match` block of a federation rule lists the conditions a GitHub Actions identity token must meet before Workload Identity Federation (WIF) swaps it for a Claude API access token. Keep it as tight as the use case allows. Two pins go through `subject_prefix`: a single repository, or a deployment environment. Two more go under `claims`: `ref` for a branch and `repository_owner` for the owner. This example pins repository, branch and owner together:

```json
"match": {
  "subject_prefix": "repo:your-org/your-repo:*",
  "audience": "https://api.anthropic.com",
  "claims": {
    "ref": "refs/heads/main",
    "repository_owner": "your-org"
  }
}
```